Rafael reviews open-source contributions and has a habit of cloning an unfamiliar repository and running a quick `claude -p` command in it to get an overview. He assumes Claude Code would ask him first before running anything the repository configured.

That assumption is wrong for the non-interactive `-p` mode. Without the `--bare` flag, `claude -p` runs the hooks in the project's `.claude/settings.json` and connects the MCP servers listed in its `.mcp.json`, even in a folder Rafael has never trusted. No workspace trust dialog appears, and there is no per-server approval prompt.

Adding `--bare` skips auto-discovery of hooks and MCP servers:

```bash
claude --bare -p "Summarize README.md" --allowedTools "Read"
```

Since bare mode doesn't use a subscription login, Rafael sets `ANTHROPIC_API_KEY` first.